Two colleagues who ask Claude in the same Slack channel to query a connected service both have that query run under the channel's credentials, not under either person's login. The reason is that Claude Tag, Anthropic's hosted Slack app, works in channels through service accounts an admin sets up for it. A person's own claude.ai connectors come into play in a channel only for that person's requests and only with that person's permission.